A release-notes tool uses an agent to read commits from `api.github.com`. Its developer stores the token so that sandboxes on a self-hosted Claude Managed Agents server see only a placeholder, but the server refuses the credential with a `400` error about the hosts.

For such an environment variable credential, a self-hosted server checks two things in `networking` (`Networking` in C# and Go). Its type must be `limited`. Each host in `allowed_hosts` must also appear in the server's `egress.allowed_hostnames` list, which sets where the egress gateway proxy may connect. The field is `allowedHosts` in Java and PHP, and `AllowedHosts` in C# and Go.

On Kubernetes, the server's list lives in `cma-server-values.yaml`:

```yaml
server:
  config:
    egress:
      allowed_hostnames:
        - api.github.com
```

The Compose stack reads it from `CMA_EGRESS__ALLOWED_HOSTNAMES` in `.env`. Entries are exact public hostnames without wildcards.